**Q: I thought the Agent Skills list had to live in the system prompt. Mine is already crowded. Is there another way?**

The system prompt is not required. You can embed the skill catalog, meaning the list of available skills with their names and descriptions, in the description of a dedicated skill-activation tool. That is a tool, for example `activate_skill`, which takes a skill name and returns the skill's content.

This placement keeps the system prompt clean, and it couples discovery with activation, because the model learns about skills in the same tool that loads them. It is the cleaner choice when your agent has a dedicated activation tool. System prompt placement remains simpler and more broadly compatible.